**What if the queue yields something that isn't a session?**

*Before I ship this: my Python loop sends everything from the Claude Managed Agents work poller straight into `handle_item()`. It's for a self-hosted sandbox woken by webhook. Will an item of another kind break it, and should I inspect `work.data.type` first?*

You can hand over every item unchecked. `handle_item()`, the worker method that services one already-claimed work item, recognizes non-session items on its own. It skips them and force-stops them, so a `work.data.type` condition in the drain loop adds nothing.

Don't confuse this with the check in the webhook handler. There you still compare `event.data.type` with `"session.status_run_started"` to decide whether to start draining at all. That test concerns the webhook event, not the work item.